Channel tagging in Claude Tag, the Slack integration in beta for Team and Enterprise plans, is a shared activity. Once someone tags @Claude in a channel, Claude works through the task while the entire exchange remains visible to everyone in that channel. All members are dealing with the same Claude. As a result, any of them can steer the work or pick it up from the point where it stopped.